A logistics company runs a shipment-tracking MCP server on Kubernetes and reaches it from Claude Enterprise through an MCP tunnel. The server's address lies outside the usual private ranges, and the tunnel's proxy logs `IP validation failed`. The developer is about to move the server to another subnet.

A configuration change is the closer fit. By default, the proxy allows only the RFC 1918 private ranges, and another address range can be allowed. The tunnel stack, the software that the company runs on its own pods or hosts, is configured through proxy settings and chart values. Anthropic lists both in the Configuration reference for Claude Enterprise MCP tunnels, at https://platform.claude.com/docs/en/agents-and-tools/mcp-tunnels/claude-enterprise/configuration. The developer looks there for the proxy settings and, because this install uses the Helm chart, for the chart values. The proxy connects to MCP servers over IPv4 only, so the tracking server needs an IPv4 address.